Overhead larger than the job being done is a real possibility when a Claude API task is lightweight. The cause is an added exchange: Claude has to request the operation and receive its result before continuing, and that takes one more round trip at minimum. This cost applies to every tool call, and it is the tool-calling latency that makes tool use a poor match for trivial responses.